**Q: So for terminal value in initiating-coverage I can use a peer multiple, or even blend the two methods. Have I got that right?**

A: You have. Task 3 (Valuation Analysis) of the initiating-coverage skill, in Anthropic's anthropics/financial-services repository, says "Choose one method or average both." The two methods are perpetuity growth, which is preferred, and the exit multiple, which is the alternative. The exit multiple method applies the current peer trading median, for example 12-15x EBITDA, to final-year EBITDA:

```
Terminal Value = EBITDA(2029) × Exit Multiple
```

The skill's illustrative case takes $800M of EBITDA at 13x, which gives a terminal value of $10,400M.